For a file that lists Claude Enterprise spend member by member and model by model, an admin exports a CSV from the analytics dashboard. A member who used two models appears in separate rows, because a row covers a single member's use of a single model, with product, requests, tokens, and spend. The selected period cannot go further than 90 days into the past. This export is the spend report.